**`enabled` and `instructions` on a Claude Tag channel resource**

`enabled` and `instructions` sit in the `settings` object of `anthropic_beta_claude_tag_slack_channel`. The first turns Claude on in the Slack channel, and the second stores its instructions. The `slack` object takes Slack's own IDs.

```hcl
resource "anthropic_beta_claude_tag_slack_channel" "incidents" {
  slack = {
    workspace_id = "T01ABCD2EFG"
    channel_id   = "C0123456789"
  }

  settings = {
    enabled = true

    instructions = <<-EOT
      Lead with what's broken and who's affected, then the next step.
    EOT
  }
}
```

Run `terraform apply`. For a channel already set up in Claude Tag, this first apply irreversibly clears stored settings that `settings` omits. The underlying Claude Tag API is a Claude Enterprise-only beta.